**A pre-move sandbox was deleted: is there anything else to remove?**

There is, if Secrets were left out of the migration. In self-hosted Claude Managed Agents on GKE, an admission policy may block Secret edits in the owner-reference loop (step 6 of the `v1beta1` move), and the workaround omits `secrets,` from that loop. Each later deletion of a sandbox that predates the move then needs a manual follow-up, or the session it served can't obtain a new sandbox. Delete the Secrets named with the prefix `<sandbox-name>-nonce`.